Executive sponsorship and governance should be in place before any AI pilot begins at an organization whose readiness total is 8-15 points, and the pilots that follow should be narrow and limited to 1-2. The total is drawn from eight dimensions rated 1 to 6 each. Anthropic's Enterprise AI Transformation Guide calls this range Building Readiness in the scoring guide for its readiness matrix.